**Q: We just moved from Claude Team to Enterprise and people say Skills and Claude in Chrome are gone. I thought Enterprise included more, not less?**

They are probably just switched off. Some features that Team plans enable by default may start disabled on Enterprise, so an admin should compare the configuration with your preferences after either a self-serve or sales-assisted migration. These capabilities are default-off on Enterprise plans:

- Skills, and by dependency Skill creation and Skill sharing (public and within the organization)
- Code execution and file creation
- Claude Design, Claude Slides, and Claude Docs, found in Organization settings > Artifacts
- Standalone Claude Design at claude.ai/design
- Claude in Chrome